**Designing an evaluation for an executor and advisor pair**

A useful test grid has two axes: several effort levels, and the advisor present or absent. Run it with your own models and tasks. The grid is needed because the two choices are linked: an executor model, the one doing the task, may consult its stronger advisor model less frequently when effort is lower. Track consult frequency across the cells when evaluating the Claude API's beta advisor tool, type `advisor_20260301`.